A brewery's tasting-notes generator has used one AWS key across several Claude workspaces over time. The developer is writing a cleaner policy for that key and plans to name only the workspaces in use today.

That list is too short. When the policy is replaced on a customer-managed encryption key (CMEK) in AWS KMS that already protects data, Anthropic needs this statement to keep decrypting that data:

```json
{
  "Sid": "AllowAnthropicCMEKDecryptExistingData",
  "Effect": "Allow",
  "Principal": {
    "AWS": "arn:aws:iam::915198916910:role/anthropic-cmek-client-us"
  },
  "Action": "kms:Decrypt",
  "Resource": "*",
  "Condition": {
    "StringEquals": {
      "kms:EncryptionContext:anthropic:compartment_uuid": ["<COMPARTMENT_UUID>"]
    }
  }
}
```

The array under `kms:EncryptionContext:anthropic:compartment_uuid` must hold the compartment ID of every workspace the key is or was attached to. Past attachments go in alongside the current ones.